A freelance designer in a hurry types `/apollo:prospect tech people who might need a rebrand` into Claude Code and gets a question back instead of a list. He wonders whether something broke.

Nothing broke. The `/apollo:prospect` skill in the Apollo plugin tells Claude to ask 1-2 clarifying questions before proceeding when the ideal customer profile (ICP), the plain-English description of the target buyer, is vague. The skill has to turn that description into structured filters, and at minimum it needs two things: a title or role, and either an industry or a company size. "Tech people" names no title or role.

To skip the questions, he can supply both parts up front, as in this example from the skill:

```
/apollo:prospect CTOs at fintech startups, 50-500 employees, New York
```